**A rewind option that `claude --help` doesn't show**

Searching `claude --help` for a way to undo an agent's file changes won't turn up the relevant option, and its absence there doesn't mean that Claude Code lacks one. The CLI takes a flag that its help output omits. With a session ID and a checkpoint UUID captured from a Claude Agent SDK session that had file checkpointing enabled, you can restore the tracked files by passing `--rewind-files`.

```bash
CLAUDE_CODE_ENABLE_SDK_FILE_CHECKPOINTING=true claude -p --resume <session-id> --rewind-files <checkpoint-uuid>
```